**Briefing: how Legora deploys Claude**

*Company.* Legora makes AI-powered legal technology for law firms and in-house legal teams, with the goal of making their work more efficient. Anthropic's customer story classifies it as a small company, located in Europe, in the legal industry.

*Anthropic product.* The product listed for Legora in that story is the Claude Platform.

*Scope of use.* Claude runs throughout Legora's platform, where it powers assistant tools, document review and intelligent workflows. Flexible agentic workflows are offered across the whole platform rather than in a single feature.

*Integration points.* Anthropic's story names three places where Claude appears in Legora's legal technology stack:

1. Assistant tools help lawyers find relevant information quickly and draft documents.
2. Tabular review capabilities are used to analyze structured legal data.
3. Agentic workflows adapt to different practice areas and case types.

The story describes these together as a comprehensive AI system that adapts to how lawyers actually work.

*Rollout.* Deployment was fast, which Legora attributes to its existing experience with AI. CEO Max Junestrand said: "We are very familiar with AI implementation, so we were up and running with Claude in no time at all." According to Anthropic, the rapid deployment let Legora begin enhancing its platform immediately and get new capabilities into lawyers' hands sooner.